Generated when you set up a self-hosted Claude Managed Agents server, the server API key authenticates requests to that server. Three kinds of client hold it. Your applications, meaning your own code and scripts, use it when they reach the server. The `ant` CLI uses it too. So does the admin CLI, `cma-server-admin`, the tool that creates environments and their environment keys. Workers that poll the server hold a different credential, the environment key.